**Q: Checking my memory: in `anthropic_beta_agents`, a predefined workflow agent shows only an ID and a numeric version, correct?**

Correct. The Anthropic Terraform provider (public beta) gives each entry of `items.multiagent.multiagent_20261001.workflows.enabled.predefined_agents` two read-only fields: `id`, a String, and `version`, a Number. Predefined agents are saved agents that a workflow run's plan can use, and each one is resolved to a specific version. The `anthropic_beta_agents` data source lists no name, model or system field for these entries. They differ from inline agents, which a run's plan defines and which are not saved; whether a plan can define those is shown by `inline_agents`, under the same `workflows.enabled` path.